An HTTP 429 response from a tool connected over MCP is one typical sign of rate limiting. Another is error text containing "too many requests", "quota exceeded" or "rate limit". A limit can also show up as throttled or delayed responses. These three detection signals are the ones listed by source-management, the skill in Anthropic's Enterprise Search plugin that manages connected MCP sources.